**Q: What's in the Zoom plugin's Windows Video SDK preflight runbook, in order?**

The Video SDK Windows 5-Minute Preflight Runbook, part of the partner-built Zoom plugin in anthropics/knowledge-work-plugins, has eight numbered parts:

1. Confirm integration surface
2. Confirm required credentials
3. Confirm lifecycle order
4. Confirm event/state handling
5. Confirm cleanup and upgrade posture
6. Quick probes
7. Fast decision tree
8. Source checkpoints

The first five are confirmations about how the integration is set up. The quick probes are three short checks of working behavior, the decision tree maps symptoms to likely causes, and the source checkpoints list official docs and raw docs in the repo.